Some paths stay blocked on an authorization server connection in Claude Tag's federated agent access: those inside the token endpoint's folder, and those containing something **Allowed API paths** can't list. Claude gets HTTP 403 "request blocked: this credential lists allowed API paths". Having Claude switch to another path is one way out. Otherwise, move the API to a different host and reconnect the server, leaving the token endpoint's host uncovered when you fill in **Allowed API hosts**.